A platform engineer keeps a huge repository on a separate disk and doesn't want to copy it. He points the modernization work at it in place, and assumes his existing protection against edits still holds.

With the Code Modernization plugin for Claude Code, the `--source` option creates `legacy/<name>` as a symlink and copies nothing. The plugin's README warns that the deny rule `Edit(/legacy/**)` matches the link's path, not its target's, so the real files are not covered by that rule.

Two additions close the gap. He allows reading the target and denies editing its real path:

```
"additionalDirectories": ["/path/to/code"]
"Edit(//path/to/code/**)"
```

The first entry lets Claude read the code where it lives, and the second goes in the deny list alongside `Edit(/legacy/**)`. In both, `/path/to/code` stands for the repository's actual location.